`autoModeEnabled` helps decide the starting permission mode of a project chat, the conversation where Claude starts and reads a project's threads, in Claude Desktop on third-party (3P). In version 19.56994.0 or later, when the key is `true` and the model can run Auto mode, the chat opens in **Auto**, unless the user has chosen a different mode for it. Project chats that already exist are included. With the key `false` or unset, or on an earlier release, the chat opens in **Manual**.